The routing test and the access test are separate requests in end-customer zero data retention (ZDR) setup. The routing test, on the Claude API, sends one request through each workspace and checks that the `anthropic-workspace-id` response header equals that workspace's ID. Until ZDR access is on, it uses a model that doesn't require data retention. The access test sends one request through the workspace for eligible customers to a model that the company's terms cover.